**My company already has self-hosted Claude Managed Agents. Do I need to apply separately?**

*A colleague says our organization was approved for the self-hosted offering, but the pages about it still look locked to me. Is there a signup form I missed?*

If you belong to a Claude Console organization that already has access to self-hosted Claude Managed Agents, sign in to the Claude Console at https://platform.claude.com and switch to that organization. After switching, reload the page that you were trying to read. Check which organization is selected, because it has to be the one that has access.

If none of your organizations has access yet, the route is your Anthropic account team. Contact them to request access to self-hosted Claude Managed Agents.